For Enterprise Frontier Safeguards (EFS, in beta), there is a dedicated rule for a company that has both a Business Associate Agreement (BAA) with Anthropic and Legacy Zero Data Retention (ZDR). That company uses EFS in a new organization. It also must not confirm that its current organization is free of protected health information (PHI). The warning applies to both places where such a confirmation could be given: the Verification Portal, which is Anthropic's site for applying to programs, and the company's Anthropic account team.